**Decision Guide: Does Cyera's Claude Marketplace Offer Match the Need?**

Cyera is a partner product on the Claude Marketplace, where it is labeled an AI Security Platform powered by Claude. It introduces itself with the line "Trust everything your AI can see and do. Secure your agents from the data layer up." The conditions below pair common situations with what Cyera says about itself and its product, Cyera Agent Guardian.

**If restrictive blocks are slowing teams down.** Cyera addresses this case under the heading "Enable Safe AI Adoption at Scale." Its claim is that a comprehensive runtime safety net removes the friction that such blocks create, which lets both development teams and business teams innovate rapidly. An organization weighing this claim is comparing two methods: restrictive blocks on one side and a safety net that works at runtime on the other.

**If protection has to reflect the organization's own setup.** Agent Guardian runs against the customer's own repositories, prompts and workstations. Cyera says the result is protection grounded in the data and access that belong to that particular organization.

**If the organization already has an Anthropic commitment.** Cyera is sold through the Claude Marketplace, and an existing Anthropic commitment can be applied to the purchase.

**If the buying route is unclear.** The marketplace page for Cyera invites prospective customers to contact the team to find the right path for their organization.